Strict tools, meaning tools sent to the Claude API with `strict: true`, keep whatever keywords their schema contains. Raw schemas sent to structured outputs do the same. Most keywords that aren't part of JSON Schema then return a 400 error that names the keyword. A property from an MCP server's schema might look like this:

```json
{ "type": "string", "x-order": 3 }
```

Remove `x-order` before sending the schema as a strict tool. Some rules and limits differ on Claude 5.5 and earlier models.